**Reference briefing: what the Revax MCP gives Claude**

**Product and audience.** Revax is an AI assistant for tax research, aimed at accountants and professional tax advisers. It can be added to Claude from the Claude marketplace, where it appears as an MCP (Model Context Protocol) listing for Revax's tax research platform.

**Main service.** The central offering is full research. By Revax's own description, a question receives a fully researched answer that draws on authoritative sources together with the knowledge base of the user's firm. Citations in the answer refer to the legislation, case law and guidance that underlie it.

**Supporting services.** Revax offers three further capabilities next to full research:

- It runs fast document search across the connected knowledge base.
- It retrieves cited passages, which lets users verify every claim.
- It gives users access to their own past research conversations.

**Tools.** The Revax MCP provides seven tools, named as follows:

```
get_conversation
get_excerpt
get_research_progress
list_my_projects
research
search_documents
search_my_conversations
```

Three of the seven names begin with `get_`: `get_conversation`, `get_excerpt` and `get_research_progress`. Two begin with `search_`, namely `search_documents` and `search_my_conversations`. The remaining two tools are `list_my_projects` and `research`.